SEP-2149, a Final Specification Enhancement Proposal for the Model Context Protocol (MCP) created on 2025-01-15, named three motivations related to membership and boundaries. Participation confusion was community members' uncertainty about who should join groups, what levels of involvement existed and how to become more involved. Scope creep was the risk that groups without explicit boundaries would gradually expand into areas owned by other groups or beyond their mandate. The third was an unclear distinction between Working Groups and Interest Groups, which produced mismatched expectations about outputs and commitment.